A beekeeping app lets a keeper see what its advice agent noted about one hive. The app already has that note's ID, yet it downloads the text of every note and filters for the one it wants.

A single read does the job. In a Claude Managed Agents memory store, each persistent text file is a memory with a `mem_...` ID, and `memories.retrieve` fetches one by that ID. The Python SDK takes the memory ID first and the store as a keyword:

```python
mem = client.beta.memory_stores.memories.retrieve(memory_id, memory_store_id=store.id)
print(mem.content)
```

No `view` argument appears, because `retrieve` defaults to `view="full"` and so includes the text in `mem.content`. The `view` parameter matters mainly on list endpoints: `memories.list` defaults to `"basic"`, which is metadata only. Memory stores are in public beta, and the SDK attaches the `agent-memory-2026-07-22` header to these calls.